A text-adventure game shows Claude's narration on screen as it is produced, instead of making players wait for a whole paragraph. The effect was built by passing `stream=True` to `client.completions.create()`. That method belongs to Text Completions, the older prompt-string interface, which version 1.x of the `anthropic` Python SDK removes, and the developer wants to keep the gradual display.

The Messages API counterpart is `client.messages.stream(...)`. A completions call with `stream=True` is ported to that method, and the narration is read from the stream's `text_stream`. The rest of the request is converted like any other completions call: the `HUMAN_PROMPT`/`AI_PROMPT` string becomes a list such as `messages=[{"role": "user", "content": "Describe the cave."}]`, and `max_tokens_to_sample=` is renamed `max_tokens=`. The game's display loop then takes its text from `text_stream`.